Claude Academy's AI Fluency for Small Businesses course teaches that AI can help with business data even if you are not data-savvy. It names three kinds of help: brainstorming, spreadsheet formulas, and plain-language explanations of your numbers. The point is one of the key takeaways in the course's lesson on using data with AI.